Kenji's shell profile exports `CLAUDE_CODE_USE_VERTEX` for an older project. He now wants Claude Code to stop picking up that provider variable, yet he does not want to edit a profile that other scripts rely on.

Claude Code's `env` setting, which defines environment variables for sessions, overwrites the same variable exported in the shell. To cancel a provider variable, he sets it to an empty string, for example in `~/.claude/settings.json`:

```json
{
  "env": {
    "CLAUDE_CODE_USE_VERTEX": ""
  }
}
```

If several settings files set the same variable, the highest-precedence file applies. The exceptions are variables Claude Code ignores in `env`, such as those that project and local settings cannot set. Sessions started by the Claude Desktop app or a self-hosted environment runner also differ: most variables already set at startup keep their values.